**`remoteFileDownloads` (beta)**

`remoteFileDownloads` is a beta setting for third-party deployments of Claude Desktop that covers files coming from SSH hosts and WSL in Code. Version v6.6395.0 (2026-11-17) changed what happens when it is unset: all but blocked file types are allowed. Device policy for the app, a configuration server, Admin Console or managed Claude Code settings keep it `limited`. A script-installed file doesn't, so `limited` has to be set in that file.